Config edits and new images enter the no-gap rollout of a Claude Enterprise MCP tunnel by different paths. On a single Docker Compose host, changed settings go into the files in `config/` before the second Compose project is started, unless you made the edit earlier. New images are set beforehand by a separate procedure, "Upgrade to a new release", so begin there and return to the no-gap steps when it directs you to.